**Q: Does the Zoom plugin for Claude have a list somewhere of the settings a Video SDK app needs in its `.env` file?**

Yes. The Zoom plugin, which lives under `partner-built/zoom-plugin` in Anthropic's knowledge-work-plugins repository, has a video-sdk skill, and one of that skill's references is titled "Zoom Video SDK Environment Variables." It sets out the standard `.env` keys in a table, and for each key it states whether the key is required, what it is used for, and where to find the value. Six keys appear there: `ZOOM_VIDEO_SDK_KEY`, `ZOOM_VIDEO_SDK_SECRET`, `VIDEO_SDK_TOKEN_ENDPOINT`, `VIDEO_SDK_BASE_URL`, `VIDEO_SDK_SESSION_NAME` and `VIDEO_SDK_USER_NAME`. The file path is `partner-built/zoom-plugin/skills/video-sdk/references/environment-variables.md`.